**An onboarding job that adds new hires to Claude Console**

Picture a nightly job that invites each new hire to a company's Claude Console organization and authenticates with a key. Inviting members is an example of a sensitive action, and the default treatment of such actions changed on January 7, 2027: keys lost the ability to perform them. Claude Platform's release note for the change was titled "Sensitive actions blocked for API keys by default."